Out of habit, a sysadmin at a textile mill starts issuing a server certificate for the mill's own hostname. The certificate is for the proxy that will let a Claude agent reach the loom-schedule MCP server on the factory network.

MCP tunnels on Claude Platform (research preview) bring their own domain. When a tunnel is created in the Claude Console, a domain of the form `abcd1234.tunnel.anthropic.com` is assigned automatically and shown on the tunnel detail page. That value is used in two places:

- as the proxy's `tunnel_domain` setting
- in the SAN (subject alternative name) of the server certificate

The proxy's routes are subdomains of this domain. The sysadmin should therefore create the tunnel first and copy its domain. In the manual flow he then generates the certificates himself; with programmatic access the tunnel stack in his network generates the CA and server certificate locally.